"It's a one-line tweak, can we skip the checks?" asks an engineer at a car rental company, who has adjusted the script that helps Claude summarize vehicle damage reports. The script is bundled in an Agent Skill, a directory containing `SKILL.md` and supporting files, that already runs in production.

Claude Platform's enterprise guidance for Agent Skills makes no allowance for small edits. Two gates apply before a new version is promoted to production. First, the full evaluation suite should be run, meaning the complete set of representative queries that tests the Skill, not a sample. Second, every update should be treated as a new deployment that requires a full security review.

The earlier approval covered the earlier version only. The engineer's one-line change therefore goes through the whole suite and a complete review before production is moved to it.